In the standard console setup for the Claude API, the reference to the Anthropic C# SDK comes from the project setup commands, so `Program.cs` doesn't have to declare the dependency. The sequence is to create the project, add the package, edit the code file, and run it:

```bash
dotnet new console
dotnet add package Anthropic
# edit Program.cs
dotnet run
```

With the `.csproj` and package reference in place from the first two commands, a `#:package Anthropic@*` line is redundant. It is also file-based-app syntax that triggers error CS1024 when the file is built through that `.csproj`.